To search and analyze Elasticsearch data in natural language, a user can connect Claude to the Elastic Cloud Serverless project where that data is kept. The Claude marketplace lists a plugin for this connection, and it shares the project type's name: Elastic Cloud Serverless. "Search, Observe, and Protect your Elasticsearch Data" is the tagline that appears under the plugin's name.